**Finding the version for a Managed Agents feature in C#**

For a C# project on the Anthropic SDK's Amazon Bedrock package, each Claude Managed Agents (CMA) capability maps to the release that added it. Deployments and environment variable credentials date from 2026-06-09 and version 0.10.0. Multiagents and outcomes, webhooks and vault validation go back to 2026-05-06 and 0.8.0. CMA Memory arrived as a public beta on 2026-04-23 in 0.6.0. Managed Agents support itself first appeared on 2026-04-08, in Anthropic.Bedrock 0.3.0.